**Q: Setting up a script that calls Claude from Python. What should I name the environment variable for my key so the SDK picks it up?**

Name it `ANTHROPIC_API_KEY`. The Anthropic Python SDK's client reads the API key from that environment variable, so the constructor can be called with no arguments:

```python
import anthropic

client = anthropic.Anthropic()

response = client.messages.create(
    model="claude-opus-5-6",
    max_tokens=1024,
    messages=[{"role": "user", "content": "Hello"}],
)
```

Set the variable in the environment where the script runs, and the key doesn't have to appear in your Python file. The same `client` object handles tool use as well: a single-tool exchange calls `client.messages.create` on it once to get the tool call and once more to return the result.